**Reviewing a pull request: one class calls `client.async()`, another builds an `AnthropicOkHttpClientAsync`. Is either of them using the Anthropic Java SDK wrong?**

Both are supported ways to call the Claude API without blocking. The first keeps the default synchronous `AnthropicClient` and inserts `async()` ahead of the service method. The second creates an `AnthropicClientAsync` at the start, so its service methods need no `async()` step. The return type is the same on both routes: `java.util.concurrent.CompletableFuture<Message>`.

```java
// Route 1: synchronous client, switched per call
AnthropicClient client = AnthropicOkHttpClient.fromEnv();
CompletableFuture<Message> a = client.async().messages().create(params);

// Route 2: asynchronous client from the beginning
AnthropicClientAsync asyncClient = AnthropicOkHttpClientAsync.fromEnv();
CompletableFuture<Message> b = asyncClient.messages().create(params);
```

Here `params` is a `MessageCreateParams`. If both classes run in one application, settle on one route, since an application should not create more than one client.